The custom-tool mock, one of two connector stand-ins in Anthropic's launch-your-agent Claude Code skill, defines a `custom` tool whose calls are answered with stubbed results. According to the skill, it is good for shaping tool-call behaviour while the founder watches. The skill also warns that it is not suitable for unattended schedules, because every call blocks until something answers it.